"Give AI the context and goals it needs" is one part of AI Fluency for Scientists (beta), a Claude Academy course. It explains that AIs tend to give generic answers unless they have context about your work. The lessons show what an AI needs to know to be helpful and how to make that context persist between sessions. By the end you have an AI that already knows your research, methods and goals, plus five experiments to try with it.